Lower average completion time on coding tasks, with quality, token usage, and cost all at similar levels, is available to coding agents in which Claude Fable 5.1 delegates to subagents. Speed is the benefit to expect, and it comes from the runs where the model proceeds with other work, since it often still waits. The design that produces this result is letting the lead agent, the one doing the delegating, continue while its subagents run.